**Why a configured fallback model is never tried**

A Claude Code user might start a session with `claude --fallback-model sonnet,haiku` and find that failed-over requests never reach `haiku`. One possible cause is the model allowlist. At the moment Claude Code reads the fallback model chain, every entry outside the allowlist is removed, and only permitted models remain as candidates. The setting that holds this allowlist is `availableModels`.